**Q: 400 `compaction_block_misplaced`. Meaning?**

Summarized messages are still sitting in front of your `compaction` block. In on-demand compaction, the Claude API beta enabled by the `compact-2026-09-04` header, the signed summary block has to come first in `messages`. Appending it to the end of the old history leaves those messages ahead of it and produces this error.

Two placements are valid. The block can be an `assistant` message of its own at the start of the list. It can also be the first content block of the first message, and that message may have either the `user` or the `assistant` role. Remove exactly the messages that the summary covers, put the block at the front, and resend.